**Q: I work in infrastructure. How does Cox Communications reach Claude, and can it intervene if an output goes off course?**

Cox accesses Claude through Amazon Bedrock. Matthew Shorts, who runs Cox's infrastructure organization, chose it because it extended the company's existing footprint and fit its security and observability principles, according to a June 29, 2026 Claude case study. Bedrock let Cox give Claude the same tooling and governance as its other models, including the open-weight models it runs and fully controls on-prem. On intervention, Shorts said: "We have a strong runtime security requirement, so we can view all calls in and out and potentially jump in and stop if it starts to drift from standards." Drift could mean straying off-brand or going against Cox's data-protection rules.